**`Claude Code ... does not support this model`**

This is the per-model wording of Claude Code's `claude_code_version_too_old` error, shown when the selected model needs a newer version:

```text
API Error: 400 Claude Code 2.1.219 does not support this model; version 2.1.255 or newer is required. Run 'claude update', or update the Claude desktop app, then try again.
```

Work can continue in the current session on a different model. In the CLI, run `/model`. With the TypeScript Agent SDK, call `setModel()` on the `Query` object in streaming input mode. With the Python Agent SDK, call `set_model()` on `ClaudeSDKClient`.